**Q: I'm new to Anthropic's claude-for-legal repo. Does the corporate-legal plugin come with a ready list of things to pull from a target company's contracts, or do I build that myself?**

It comes with one. The corporate-legal (Corporate Counsel) plugin's tabular-review skill includes a reference file, `references/ma-diligence-columns.md`, which defines a schema named "M&A Diligence — Standard". That schema is the default set of columns for a buy-side review, meaning the acquirer's review of the target company's contracts.

The file describes itself as "a starting point, not a checklist." You begin with the standard columns and then add or cut them to suit the deal. Its stated reason is that the purchase agreement's reps (representations) and the request list drive what actually matters in a given transaction.